`/aikido:scan` is the scanning command of the Aikido Security plugin for Claude Code. Running it checks modified or new files for security issues, applies fixes for what it finds and re-scans until the code is clean. The user types it in a Claude Code session as shown:

```
/aikido:scan
```